**After upgrading the Anthropic Python SDK from 0.x to 1.x, my `respx` mocks stopped catching Claude API calls, and I got no warning. What changed underneath?**

The HTTP library changed. In version 1.x of the `anthropic` Python SDK, the HTTP layer moved from `httpx` to `httpx2`, a maintained fork of `httpx`. Tools that work by patching `httpx` silently stop seeing the SDK's traffic.

That affects HTTP mocking such as `respx`, `pytest_httpx` and `vcr`, and also tracing instrumentation such as `HTTPXClientInstrumentor` from OpenTelemetry or Sentry's `HttpxIntegration`. Search your project for those names. Also search for `import httpx` and `from httpx`, since those modules may be handing `httpx` objects to an SDK that now runs on `httpx2`.